**The Zoom plugin and its Team Chat troubleshooting guide**

The Zoom plugin is a Claude plugin for planning, building and debugging Zoom integrations. It lives in the `partner-built` folder of Anthropic's knowledge-work-plugins repository on GitHub. One of its skills, team-chat, includes a troubleshooting guide titled "Common Issues and Solutions", which offers quick diagnostics and fixes for Zoom Team Chat development. The guide's topics include authentication errors, webhook problems, Bot JID issues, messages that fail to send or display correctly, and buttons that do not respond.